Keeping a customer's security data inside its own AWS environment, off the public internet and away from shared infrastructure, is what Anthropic's case study says one security platform achieves by offering Claude through Amazon Bedrock. Security and privacy drove the decision to take that route. The platform is Panther, whose founder, Jack Naglieri, called privacy and Panther's single-tenancy nature "the biggest thing."